Playing synthesized speech, playing back a recording, running sound through an effects or processing pipeline, and offering a virtual microphone with custom content all depend on placing audio of one's own into a session. Those are the four use cases given for audio injection with the Zoom Video SDK in Send Raw Audio, a Windows example that ships in the Zoom plugin of Anthropic's knowledge-work-plugins repository.